`installPath`, in Claude Code's `claude plugin list --json` output, is the directory a plugin loads from. It is absent for built-in plugins, and it is not the load directory for a plugin that sessions load in place from its marketplace's folder. For that kind of plugin, `readFromFolder` gives the source directory inside the folder and `folderVersion` gives the version Claude Code loaded from it, which can differ from `version`. `folderVersion` is absent when the plugin didn't load or declares no version. Both `readFromFolder` and `folderVersion` require v2.1.289 or later.

```bash
claude plugin list --json
```